A property-inspection app on Claude Mythos 5.1 shrinks long chats by recompressing old photos, shortening earlier lookup results and tidying the arguments of past tool calls. The developer assumes that small, meaning-neutral cleanups are safe.

They are edits under preserved thinking, the Mythos 5.1 check that matches each replayed `thinking` block against the conversation that produced it. The check has a defined list of ignored differences, such as key order and `cache_control` markers. Everything off that list counts, including `tool_use.input` values, tool-result text, image bytes and interior whitespace.

Each of the app's three cleanups therefore invalidates every thinking block that follows: the reasoning is lost (`drop_block`) or the request fails (`error`). The fix is to resend earlier photos, tool inputs and tool results exactly as first sent, and to add new material by appending.